Writing a response file doesn't by itself show that your answer to a Safety Case (flagged activity sent for your review) was received in the Enterprise Frontier Safeguards beta. Anthropic closes the case when it reads a valid response, so a case that stays open a day after the write needs troubleshooting. A response sent through the Safety Cases API closes the case immediately. On either route, the confirmation to look for is the close reason `responded`.